Campsite managers send in a sheet of pitch reservations and expect an arrivals roster back. Sketching the design, the developer draws two boxes, one for getting the sheet in and one for getting the roster out, and starts searching for two different APIs.

For Managed Agents on Claude Platform, a single namespace in the TypeScript SDK, `client.beta.files`, covers both directions. `upload` provides input files, which a session mounts through `resources`. `list` and `download` retrieve what the agent wrote to `/mnt/session/outputs/`.

```typescript
import fs from "fs";

// In: before creating the session
const file = await client.beta.files.upload({
  file: fs.createReadStream("data.csv"),
});

// Out: once the agent has written its files
const files = await client.beta.files.list({
  scope_id: session.id,
  betas: ["managed-agents-2026-04-01"],
});
for (const f of files.data) {
  if (!f.downloadable) continue;
  const resp = await client.beta.files.download(f.id);
}
```

The list also holds mounted files, hence the `downloadable` check. Outputs can take about 1-3 seconds to appear after `session.status_idle`.